A price-comparison agent worked for months. Then its developer added a browser use toolset entry so that Claude could visit shop pages, and the Claude API began rejecting the requests. The agent's own `write_comparison` tool had not changed.

The cause is the `fine-grained-tool-streaming-2025-05-14` beta header that the agent still sends. This header turns on fine-grained tool streaming, meaning tool input is delivered as it is generated, without buffering or validation. It cannot share a request with a browser use or computer use toolset entry, and the API rejects any request that contains both.

To fix it, the developer removes the header and marks the user-defined tools that need fast delivery, adding `"eager_input_streaming": True` to the Python definition of `write_comparison`. The request stays a streaming one, and the client keeps guarding its parse against partial or invalid JSON.